**A place for what the audit has to ask the owners**

Auditing a router and its subagents can turn up rules that conflict, agents whose ownership is unclear, and tools that could return less, for example by filtering, searching or paginating. The last matters because a leaner tool can make it better to fold a subagent into the main agent than to leave it a separate context. Anthropic's single-agent-loop-kit has Claude gather all three kinds of issue in one part of the plan, titled "Open questions for owners".